**Q: What does Claude Max cost, and can I pay for a year up front?**

The Claude Max plan costs $100 per month. Paying annually isn't an option, because Max is currently available only as a monthly subscription. The $100 figure applies to web subscriptions only. If you subscribe on mobile, the price may vary depending on your app platform, so the amount shown in a mobile app can differ from the web price. Also keep in mind that prices and plans are subject to change at Anthropic's discretion.